`gcp_service_account_key` and `oauth2_jwt_bearer` credentials share their update rules in the Claude Tag API (beta, Claude Enterprise organizations only). The `auth` object changes only the fields sent in it, and `null` resets an optional one. Any update that changes a setting, such as `scope` or `token_endpoint`, must include the secret: `key` for the first type, `private_key` for the second. Otherwise the response is `400` with `credential_auth_required`. Whatever secret you send replaces the stored one.